This Python `config` for a Claude Managed Agents (beta) cloud environment gets rejected with a 400 error:

```python
config={
    "type": "cloud",
    "packages": {"pip": ["numpy"]},
    "networking": {"type": "limited"},
}
```

It asks for a package to be installed while restricting the network and leaving package manager access off. The repair goes in `networking`, which should become `{"type": "limited", "allow_package_managers": True}`. Any environment pairing `packages` with `limited` mode needs `allow_package_managers` set to `true`.